At a regional retailer, inventory records, supplier notes and sales history sit in separate systems that don't talk to each other. The IT director's AI pilots handle simple requests but stall on anything ambitious, and he wants to know why.

The 2026 State of AI Agents Report calls context the real bottleneck. Complex tasks need disproportionately more context, meaning relevant input information, to go well. For some organizations, the report says, costly data modernization and investments to surface contextual information may be the primary bottleneck for AI adoption. It adds that companies with fragmented or siloed data will struggle to unlock sophisticated AI use cases. The retailer's disconnected systems fit that description, so the report's reasoning directs his attention to the data before anything else.